**What URL, permissions and formatting do I need to post a Zoom chat message on someone's behalf?**

That is the Zoom Team Chat API, the user-level messaging API for Zoom Team Chat. The API Selection Guide in the Zoom Plugin (Anthropic's knowledge-work-plugins repository) lists these details:

- Endpoint: `POST https://api.zoom.us/v2/chat/users/me/messages`
- Scopes: `chat_message:write` and `chat_channel:read`
- Message format: plain text or markdown

Authentication is User OAuth with the authorization_code flow, and the resulting messages appear from the authenticated user. Since the format is plain text or markdown, the rich cards that the Zoom Chatbot API offers are not available on this endpoint.